At least 40 to 50% of expert time in claims operations went to making sense of documents before Claude was adopted. The material arrives through email, fax, paper and phone, so someone has to rekey it by hand or run it through OCR (optical character recognition). Of the four exabytes of data the insurance industry sits on, under 15% is usable by the estimate of Bill Pieroni, an executive at DXC Technology. These figures appear in Anthropic's case study on DXC.